**"12-Factor Agents" is by the HumanLayer guy, right?**

Correct. Dexter Horthy of HumanLayer wrote "12-Factor Agents: Patterns of reliable LLM applications," which was published in April 2025. Anthropic's November 2025 article on three Y Combinator startups reported that the guide went viral. It synthesized the HumanLayer team's experience building production agent systems and highlighted best practices for context engineering, which the article called an emergent discipline. Horthy documented these learnings after HumanLayer's conversations through Q1 2025 with dozens of engineering teams, each of which, he said, had rolled its own agent architecture.